Digging through an abandoned static-site generator plugin, a developer finds code that handles five file commands from Claude, including one that undoes an edit. He wants to know what generation of integration he is looking at before reviving it.

The plugin declares `text_editor_20241022`, the initial version of the text editor tool on Claude Platform. It was released on October 22, 2024 with Claude Sonnet 3.5, a model that has since been retired. That first version let Claude view, create and edit files through the commands `view`, `create`, `str_replace`, `insert` and `undo_edit`.

Reviving the plugin means choosing a model other than the retired Claude Sonnet 3.5 and matching the tool version to it. The command set has changed since 2024: `text_editor_20250429`, the release for Claude 4, removed `undo_edit` while keeping the other four commands.